"Build a Self-Improving Harness from Human Feedback" is a Jupyter notebook in the Building Effective Agents Cookbook. Within the `patterns/agents` directory of the `anthropics/claude-cookbooks` GitHub repository, its path is `self_improving_harness/self_improving_harness.ipynb`. It is the last of the six notebooks that the cookbook's README lists under Getting Started as detailed examples.